MCP trace context is the W3C `traceparent` value that the Claude API adds to `params._meta` in Model Context Protocol (MCP) requests such as `tools/call`. On a `tools/call` request, the value references the MCP client span. Your server reads it and places its own OpenTelemetry spans under the API's spans. The API includes it in either of two cases: your request to Claude carried a `traceparent` header, or a destination (the OTLP endpoint configured to receive API spans) receives that request's spans.